**Claude Managed Agents on Bedrock: who runs it, and who sends the bill?**

*I'm new to this. Our company does everything in AWS, and a colleague said we can run Claude Managed Agents there. If so, do we pay Anthropic, and how are permissions handled?*

Your colleague is right. Claude Managed Agents launched on Amazon Bedrock on December 1, 2026, and it is in beta there. On Bedrock, AWS is the operator of the service, and AWS is also the one that bills you for usage. Access is controlled through AWS IAM, so that is where you decide who can use it.